A DNS TXT record is how you show that you control the domain of a Linked billing app, part of the Claude Platform OAuth beta. Publishing the app can ask you to add one. The Claude Console gives you the record in the **Prove your domain** step of the checklist on the app's page, and that step also sets the homepage. Add the record long before your launch date, because DNS changes can need as much as 48 hours to take effect.